With an hour free, a hobbyist programmer wants the shortest path to seeing Claude type into a Mac application.

The computer-use-best-practices quickstart in Anthropic's anthropics/claude-quickstarts repository offers two ways in. Someone using Claude Code can open the project folder in it and run `/first-run` for a guided walkthrough. Otherwise, three commands are needed:

```bash
python -m pip install -r requirements.txt && python -m playwright install chromium
echo "ANTHROPIC_API_KEY=<YOUR API KEY HERE>" > .env
python -m computer_use "open TextEdit and type hello world"
```

The first installs the dependencies and Chromium, the second writes the API key to `.env`, and the third starts the agent. This task moves the real mouse and keyboard, so the README says to read its caution block first, which advises a disposable macOS VM. Python 3.11+ is required.